**A 200 MB request body: which Claude API endpoints will take it?**

On the first-party Claude API, it fits the size limits of the Batch API and the Files API, but not the other two:

| Endpoint type | Maximum request size |
| --- | --- |
| Messages API | 128 MB |
| Token Counting API | 128 MB |
| Batch API | 256 MB |
| Files API | 500 MB |

Sending 200 MB to the Messages API or the Token Counting API fails with a 413 `request_too_large` error. On the first-party API, Cloudflare returns that error before the request reaches the API servers. These maximums describe the first-party Claude API only; if you reach Claude through another platform, check the limits for that platform separately.